**`cms-setup/accounts.tf` and perimeter configuration**

`cms-setup/accounts.tf`, a file in the Terraform module for Enterprise Frontier Safeguards (EFS), lists EFS service accounts. The commands that link a project and the commands that give access to the encryption key are the other places where the accounts are listed. A platform running EFS (beta) on Claude Models on Google Cloud (Google managed) inside a VPC Service Controls perimeter must configure that perimeter to allow them, and should talk to its Anthropic account team first, because the control can block setup.